**Rotating saved credentials after a key leak**

Rotating saved credentials is the third step in responding to a leaked key on Claude Code's self-hosted Agent Proxy, after revoking the key and installing a new one. Find each Claude Tag bundle that applies to sessions in the key's environment, and each connector added without a bundle that reaches those sessions. For every secret and OAuth sign-in saved in them, rotate it at the service that issued it. Then save the new value, or sign in again.